`earlierNames: false` doesn't remove the need to name Services for the egress gateway. For self-hosted Claude Managed Agents on Kubernetes first installed at 0.15.0 or earlier, that server values setting only changes which names go into a sandbox values file that sets `egress.mode: gateway`. Use the current ones:

```yaml
egress:
  gateway:
    serverService: cma-server
    serverEgressService: cma-server-egress
```

Each such file needs both values, and leaving them out makes `helm upgrade` fail.